**Does a mounted repo in Claude Managed Agents always come up on `main`? We do our work on `develop`.**

It isn't tied to `main`. In the Managed Agents beta, a repository mounted through a `github_repository` session resource is checked out at that repository's default branch, whatever it happens to be. To start somewhere else, set the optional `checkout` field, which takes either a branch or a commit. For your case, in Python:

```python
{
    "type": "github_repository",
    "url": "https://github.com/org/repo",
    "checkout": {"type": "branch", "name": "develop"},
}
```

The branch form uses a `name` key, as in `{"type": "branch", "name": "main"}`. The commit form uses a `sha` key instead: `{"type": "commit", "sha": "..."}`. C# and Go spell the field `Checkout`.